Volunteers at a food bank get shift announcements from a Go service that Amara maintains. She wants the service to have the wording drafted for her and to stop visibly when a request fails.

The Anthropic Go SDK reaches the Claude Messages API through `client.Messages.New`, which takes a context and an `anthropic.MessageNewParams` struct. It hands back two values, a message and an error, so Amara checks `err` before touching the reply:

```go
client := anthropic.NewClient()

message, err := client.Messages.New(context.Background(), anthropic.MessageNewParams{
	Model:     anthropic.ModelClaudeOpus5_6,
	MaxTokens: 1000,
	Messages: []anthropic.MessageParam{
		anthropic.NewUserMessage(anthropic.NewTextBlock("Announce Saturday's sorting shift.")),
	},
})
if err != nil {
	log.Fatal(err)
}
```

Her prompt is wrapped twice: `anthropic.NewTextBlock` holds the words, and `anthropic.NewUserMessage` turns that block into a user message. The SDK is imported from `github.com/anthropics/anthropic-sdk-go/v2`.